Tour operators keep complaining about an itinerary builder that sends them back through the approval screen whenever their Claude credential is rejected. Most of those trips are unnecessary.

The builder uses linked billing, the Claude Platform OAuth beta where a customer's Claude organization pays for requests made with that customer's access token. A 401 `authentication_error` from the Claude API means the token no longer works: it expired, a refresh replaced it, or it was revoked. Begin by resending with the newest access token that you hold for the operator, or refresh the OAuth tokens.

Ask the customer to link again only in three cases:

- their user profile shows as **Unlinked**
- you hold no refresh token for them
- the refresh returns `invalid_grant`

Endpoints and behavior can change while the service is in beta.